Joaquim is organizing his grandmother's ninetieth birthday lunch. He has a page of details about her: the village where she was born, her cat's name, the dish she is known for. He would like to turn them into a game for the tables, but he isn't sure that personal details count as suitable material.

They do for Crossword Puzzle Maker, Pagespool's plugin in the Claude marketplace. One of its components, crossword-puzzle-maker, is described as being for use when someone wants a crossword puzzle to print, built from a list of words, a topic, a vocabulary unit or facts about a person. The examples in that description include a worksheet for a class, practice for a language and a birthday. Joaquim's case combines facts about a person with a birthday, so he gives Claude those details and asks for a crossword about his grandmother.